Someone who keeps their books in QuickBooks Online and wants to do that work inside Claude can look to a plugin in the Claude marketplace. The listing opens with the line "Do your QuickBooks Online bookkeeping in Claude." The plugin is named Intuit QuickBooks, and its page is found at claude.com/marketplace/plugins/quickbooks-labs.